**Q: Our Claude Approvals policy relaxes things for Dependabot using `pr/opened_by`. A teammate pushed a fix to the bot's PR and the lighter requirement vanished. Bug?**

A: That's the intended behavior. `pr/opened_by` holds the account that opened the pull request, but after someone else pushes to a bot's pull request, an override on `pr/opened_by = bot:dependabot` stops lowering what the rule asks for.

```yaml
    verdict: { claude: comments, seats: 2 }
    override:
      - { if: "pr/opened_by = bot:dependabot", verdict: { claude: comments, seats: 1 } }
```

The related fact in `.claude/approvals.yml` is `pr/authors`, which is wider. It holds the known authors: accounts that wrote or pushed a commit, plus the account that opened the pull request. It is a list, so write it with `ANY` or `ALL`, as in `"ALL pr/authors = bot:dependabot"`.